**Worked example: counting turns for thinking block clearing**

Thinking block clearing (`clear_thinking_20251015`) is a beta context editing strategy on the Claude API for managing context and prompt caching when a conversation carries `thinking` blocks from earlier turns. This Python SDK call to `claude-opus-5-6` keeps two turns of thinking, where `messages` holds the history listed below it:

```python
response = client.beta.messages.create(
    model="claude-opus-5-6",
    max_tokens=16000,
    messages=messages,
    betas=["context-management-2025-06-27"],
    context_management={
        "edits": [
            {
                "type": "clear_thinking_20251015",
                "keep": {"type": "thinking_turns", "value": 2},
            }
        ]
    },
)
```

1. User text opens turn A. The assistant replies with thinking and text.
2. User text opens turn B. The assistant replies with no thinking block.
3. User text opens turn C. The assistant replies with thinking and a tool call.
4. The user message contains only `tool_result` blocks, and the request ends here.

Message 4 continues turn C, because a message made up solely of `tool_result` blocks does not begin a turn. Every other kind of user message does.

With a value of 2, the counted turns are C, which is in progress, and B, which counts even though it holds no thinking. Turn A's thinking is cleared. Raising the value to 3 reaches A, since the last three turns including the current one are kept.

Now suppose turn C finishes and the next request ends with fresh user text. That message opens turn D. A value of 1 then covers D alone, so the thinking from A and C is cleared.